**`description` in plugin front matter**

`description` must be a single text value, not a list, in the YAML front matter of each skill, command, and agent file of a Claude directory plugin. The front matter itself has to be valid YAML. The Claude plugin directory blocks a plugin whose front matter doesn't parse or whose `description` isn't text. A file with no front matter at all, or with front matter that lacks `description`, receives only a warning.

```yaml
---
description: Summarizes the changes on the current branch.
---
```